Thirteen storefront tools cover what a hosted shopping agent can do against a store in the `anthropics/commerce-agents` repository. Products are handled by `search_products` and `get_product_details`. The cart has `get_cart`, `add_to_cart`, `update_cart_item` and `remove_from_cart`. Preferences and memory use `get_preferences`, `save_memory` and `recall_memories`. Orders have `get_orders` and `get_order_status`, while `search_policies` and `get_fulfillment_options` complete the set. All thirteen are served by storefront-mcp-server, the repository's reference MCP server.